Spotting the Claude Code tool whose proposals get rejected most often is a matter of comparing four pairs of numbers from the Claude Code Analytics API. Edit, MultiEdit, Write and NotebookEdit each have a count of proposals the user `accepted` and a count the user `rejected`. For example, 12 accepted and 2 rejected MultiEdit proposals mean that 2 out of 14 were turned down. The pairs are keyed `edit_tool`, `multi_edit_tool`, `write_tool` and `notebook_edit_tool`, and they are grouped in each record's `tool_actions` object.